**Q: I'd like Claude's JSON to match my schema every time, but I heard that feature is still beta. True?**

On the Claude API, that information is out of date. The feature is structured outputs, which provides guaranteed schema conformance for Claude's responses. It left beta on the Claude API on January 29, 2026 for Claude Sonnet 4.5, Claude Opus 4.5 and Claude Haiku 4.5, and no beta header is required there. The release also brought expanded schema support and improved grammar compilation latency.

The platform matters, though. At that date, structured outputs remained in beta on Amazon Bedrock and Microsoft Foundry. If you heard "beta" from someone using one of those platforms, that could explain the difference.